**Q: I'm on "Accept all edits," yet Claude still stopped with a "Security review" prompt when adding a link to my slide. Where's the setting to always allow it?**

There isn't one. Claude for Google Workspace, the beta sidebar for Google Docs, Sheets, and Slides, stops and asks before three actions: inserting an image from a web address, adding a link, and removing anyone's access. This holds regardless of mode, so it happens both in "Ask before edits" (the default) and in "Accept all edits," which skips approval only for ordinary content edits. These prompts carry the "Security review" label and have no "always allow" option, so your approval is needed whenever Claude is about to take one of those actions.